**Which Python class represents settings, messages and content**

Code written with the Claude Agent SDK for Python deals with three groups of things: the configuration it passes in, the messages, and the content blocks. Configuration, such as `system_prompt` or `max_turns`, is expressed with `ClaudeAgentOptions`. Messages come in assistant, user, system and result varieties, represented by `AssistantMessage`, `UserMessage`, `SystemMessage` and `ResultMessage`. For content, text is a `TextBlock`, tool use is a `ToolUseBlock`, and a tool result is a `ToolResultBlock`.

```python
from claude_agent_sdk import ClaudeAgentOptions

options = ClaudeAgentOptions(system_prompt="You are a helpful assistant", max_turns=1)
```